A repeat call is a rare behavior with async tools on the Claude Messages API: Claude calls the same tool again and doesn't use the late result, the `tool_result` block that the application sent for the earlier running call. It matters when a second run would cost money or change something. For such tools, the application should make a repeat call safe. It can return the job that is already running, or that job's stored result, and skip starting the work a second time.